**What `--tools "default"` includes in Claude Code**

`--tools "default"` selects Claude Code's default set of built-in tools, and that set has platform-specific gaps. On macOS, Linux, and WSL, it omits `Glob` and `Grep`.

```bash
claude --tools "default"
```

Task-tracking tools are opt-in. You get them by writing their names in the `--tools` value, the same way the flag accepts a list of tool names such as `"Bash,Edit,Read"`.